**Q: Sorry if this is basic. Our organization has a setting that lets each member export their own data by themselves. If an admin changes it, where does that show up in the Claude Compliance API?**

It shows up in the activity feed, `GET /v1/compliance/activities`, as part of a `ClaudeOrganizationSettingsUpdated` activity. That activity lists changed settings in its `updates` array, and the entry you want has the type `allow_member_data_export`. It records a change to the organization's per-member self-serve data export setting. The `previous_value` field gives the value before the change and `current_value` gives the value after it, each as a boolean or null:

```json
{
  "type": "allow_member_data_export",
  "current_value": true,
  "previous_value": false
}
```